A backend engineer's startup script exits with an error whenever `ANTHROPIC_BASE_URL` is unset, which seemed like a sensible guard. On the team's Linux server, desktop-app coding sessions over SSH now never start.

The guard breaks the version check that Claude Desktop on 3P performs on an SSH host. Claude Desktop's remote server on the host runs the corporate launcher (the organization's program that starts Claude Code) with the Claude Code engine's path and `--version`. This happens under a time limit, when Claude Desktop places the engine on the host or checks the one already there.

That run gets none of the variables that Claude Desktop sets for a session, `ANTHROPIC_BASE_URL` among them, so their absence must not make the launcher fail. His launcher should run the given path with `--version` and exit with Claude Code's status.